A Claude Desktop user whose SSH remote session depends on an organization's launcher may be able to start over with the remote host's own AWS or Google sign-in. Selecting **New session** creates a session that uses this sign-in, if one exists on the host. That choice goes with the card "This session needs your organization's launcher", which Claude Desktop displays only when a new session is able to use an AWS or Google sign-in on the host.